An analyst at a health technology investment fund is preparing a one-paragraph profile of a company that helps hospitals prepare patient data for quality registries. She needs its age, its leader, its technology and its size. Anthropic's April 8, 2026 article "How Carta Healthcare gets AI to reason like a clinical abstractor" lists these facts. Carta Healthcare is a clinical data management company founded in 2017, and its CEO is Brent Dover. According to the article, its stack was Claude in Amazon Bedrock, it had grown 10x in the previous three years, and it supported more than 125 hospitals. The growth and hospital figures describe the company as of April 2026, so the analyst dates them in her profile and attributes them to Anthropic's article.